Sending Claude a message from inside another Mac application takes a double-tap of the Option key, provided that default shortcut is turned on and Claude Desktop is running. A text box opens for the message, and either Enter or the arrow icon sends it as a new chat. This is how a conversation begins with quick entry, a Claude Desktop feature for macOS 12 or later.